# Code review: an Update Workspace body with four faults

A teammate prepared this body for the Claude API's Update Workspace endpoint (`POST /v1/organizations/workspaces/{workspace_id}`, in the beta organization API):

```json
{
  "name": "",
  "display_color": "3366FF",
  "tags": { "anthropic-team": "search" },
  "data_residency": {
    "allowed_inference_geos": ["us"],
    "default_inference_geo": "global"
  }
}
```

**The empty name.** A Workspace name runs from 1 to 255 characters. Supply a real name, or leave the field out if the name shouldn't change.

**The color without its hash.** This field is the hex code that represents the Workspace in the Anthropic Console, and its pattern is `^#[0-9A-Fa-f]{6}$`. The six digits are fine, but the `#` in front is missing. The maximum length is 7.

**The tag key.** Tags are user-defined pairs of string keys and string values, and the field may also be null. Keys starting with `anthropic` are not allowed, so `anthropic-team` needs another name.

**The mismatched geos.** `default_inference_geo` is the inference geo that applies when requests omit the parameter, and it has to be one of the entries in `allowed_inference_geos`. Here the list holds only `"us"` while the default is `"global"`. Three fixes work: change the default to `"us"`, add `"global"` to the list, or replace the list with the string `"unrestricted"`, which allows all geos and is the one case exempt from the membership rule.

The revised body takes the first fix:

```json
{
  "name": "Search",
  "display_color": "#3366FF",
  "tags": { "team": "search" },
  "data_residency": {
    "allowed_inference_geos": ["us"],
    "default_inference_geo": "us"
  }
}
```